Marcus, an indie musician, wants to copy details from his other social pages onto his page on Claude: the display name "@marcusbeats," a 400-character blurb, two websites, and an animated GIF.

None of those fits a Claude profile (in beta on Ultra plans), which has these limits:

- **Name:** optional, up to 50 characters, with no @ sign.
- **Bio:** up to 280 characters.
- **Links:** one each for X, Threads, GitHub, and a website.
- **Photo:** a PNG, JPEG, or WebP upload up to 10MB, or a chosen avatar.

Marcus drops the @ sign, trims the blurb, picks one website, and clicks his picture to upload a JPEG. That picture is also his Claude account photo. Adding or changing the name, bio, or links requires a paid plan, and people whose only paid plan is Team or Enterprise may only be able to edit the bio and photo.